A 400 error greets the developer of a sports-statistics dashboard whenever he creates his agent's sandbox configuration. He asked for `numpy` to be preinstalled and carefully wrote both Python registry hostnames into the allowlist, so the rejection puzzles him.

Claude Managed Agents (beta) does not treat that allowlist as a substitute for the package flag. A cloud environment with `limited` networking that specifies `packages` must set `allow_package_managers` to `true`. The flag defaults to `false`, and in that state the API rejects the request even when `allowed_hosts` lists `pypi.org` and `files.pythonhosted.org`. The working Python SDK call is:

```python
environment = client.beta.environments.create(
    name="sports-stats",
    config={
        "type": "cloud",
        "packages": {"pip": ["numpy"]},
        "networking": {"type": "limited", "allow_package_managers": True},
    },
)
```

The flag already covers both Python hosts, along with other registries and code hosts. If the agent processes untrusted input, a successful prompt injection could use an allowed host to copy files out.